**Our teams named the same Atlassian integration three different ways. Do I have to dedupe those myself when I count connector adoption in Claude Enterprise?**

The Claude Enterprise Analytics API handles variants like these for you. Its connector usage endpoint, which breaks down adoption by connector, normalizes names across sources. For instance, `Atlassian MCP server`, `mcp-atlassian`, and `atlassian_MCP` are all reported as `atlassian`. The practical effect is that the name in the response may differ from the label a team typed. If your report searches the results for `mcp-atlassian`, it won't find that string; match on the normalized `atlassian` instead.